`forceLoginOrgUUID` takes the **Organization ID** from the Enterprise Admin Console, not the **Parent organization ID**. After turning on sign-in from Claude Code, copy the ID from **Organization settings > Organization and access** and add it to Claude Code's managed settings:

```json
{
  "forceLoginOrgUUID": "xxxxxxxx-xxxx-xxxx-xxxx-xxxxxxxxxxxx"
}
```

Deploy the managed settings to the pilot developers' computers first. If the key already holds another organization's ID, list both: `"forceLoginOrgUUID": ["other-id", "your-id"]`.